Money changes hands from the first trial request. Suppose a coworker on your app's **Test users** list links their team's organization, and your app then bills a Claude API request to it. Anthropic charges that team's organization for the request, treating it like any other customer. This is how testing works for Linked billing apps, which are in beta under Claude Platform OAuth, so the trial period carries a real cost.